**My batch listing printed nothing and exited cleanly**

*A nightly Go script lists our Claude message batches with `ListAutoPaging`. Last night the output was empty and the exit code was 0. How can I tell "no batches" apart from "the call failed"?*

Ask the iterator once the loop is over. `client.Messages.Batches.ListAutoPaging` in the Claude Go SDK returns a single value, the iterator, with no `err` beside it. A failure is detected through `iter.Err()` after `for iter.Next()` finishes:

```go
iter := client.Messages.Batches.ListAutoPaging(ctx, anthropic.MessageBatchListParams{Limit: anthropic.Int(20)})
for iter.Next() {
    fmt.Println(iter.Current().ID)
}
if err := iter.Err(); err != nil {
    log.Fatal(err)
}
```

If your script ends at the loop's closing brace, it never looks at the error. Add those last three lines and a failed listing will stop the script with a message.